A trainer preparing new shift leads needs a simple outline of what happens between a machine stopping and the stoppage appearing in the next report, including where Claude works and where a person does.

The `breakdown-to-next-report` skill in Anthropic's Claude for Manufacturing plugin has five steps:

1. A machine goes down.
2. The evidence is read together: sensor window, maintenance history, photographs and the manufacturer's manual.
3. The likely causes are ranked.
4. The technician works the list.
5. The diagnosis and the resulting downtime feed into the next production report's downtime log and exceptions, through the `daily-production-report` skill.

Step 4 belongs to a person at the physical machine, and the chain pauses there by nature. Any safety implication of the failure is surfaced before any diagnosis.